**List Plugin Installation Settings**

List Plugin Installation Settings is an endpoint of the Claude API's Plugins API, called as `GET /v1/organizations/plugins/{plugin_id}/installation_settings`. For one organization-owned Plugin, it returns the installation settings, the records that say which members the Plugin is for. Results are ordered by creation time, with the most recently created setting first. Like the rest of the Plugins API, the endpoint is available to Claude Enterprise organizations only, and it excludes Claude Platform (Claude Console) organizations and organizations with HIPAA readiness enabled.